A support engineer gets a report that a Claude Code plugin misbehaved after a user typed a word where a number belonged. The plugin-settings skill in plugin-dev advises validating values read from a `.claude/plugin-name.local.md` settings file. Its example handles a field named `max_value`: the value must match `^[0-9]+$`, meaning digits only, and lie between 1 and 100. Anything else produces a warning on stderr and a fallback to the default of 10. `$FRONTMATTER` is the YAML block already extracted from the file:

```bash
MAX=$(echo "$FRONTMATTER" | grep '^max_value:' | sed 's/max_value: *//')

# Validate numeric range
if ! [[ "$MAX" =~ ^[0-9]+$ ]] || [[ $MAX -lt 1 ]] || [[ $MAX -gt 100 ]]; then
  echo "⚠️  Invalid max_value in settings (must be 1-100)" >&2
  MAX=10  # Use default
fi
```

The script continues with `MAX=10` instead of exiting.